**Softr connector: workflows**

The Softr connector gives Claude the ability to build workflows in Softr, an AI app builder. A workflow here is a multi-step automation made of triggers, actions and branching logic. Claude can test each step against real data, and it can publish the workflow when it works.